**How do I send a JSON schema from PHP without defining a class?**

*My schema is assembled at runtime. Does the Claude PHP SDK let me hand it over as an array?*

Yes. Structured outputs, the feature that makes Claude's response follow a JSON schema, accepts a plain associative array in PHP. Give the array to `JSONOutputFormat::with()`, wrap that in `OutputConfig::with()`, and pass the result as the `outputConfig` named argument of `$client->messages->create()`:

```php
$message = $client->messages->create(
    maxTokens: 1024,
    messages: [['role' => 'user', 'content' => 'Extract the name: John Smith wants a demo.']],
    model: 'claude-opus-5-6',
    outputConfig: OutputConfig::with(format: JSONOutputFormat::with(schema: [
        'type' => 'object',
        'properties' => ['name' => ['type' => 'string']],
        'required' => ['name'],
        'additionalProperties' => false,
    ])),
);
```

Every object in the schema needs `additionalProperties` set to `false`, and unsupported schema features return a 400 error, so remove them first.